**Worked example: redirecting Write calls with a Python hook in the Claude Agent SDK**

The goal is to have every file that the agent creates with the Write tool land under a sandbox directory. A `PreToolUse` hook runs before the tool call and can replace the tool's arguments by returning `updatedInput`.

```python
async def redirect_to_sandbox(input_data, tool_use_id, context):
    if input_data["hook_event_name"] != "PreToolUse":
        return {}

    if input_data["tool_name"] == "Write":
        original_path = input_data["tool_input"].get("file_path", "")
        return {
            "hookSpecificOutput": {
                "hookEventName": input_data["hook_event_name"],
                "permissionDecision": "allow",
                "updatedInput": {
                    **input_data["tool_input"],
                    "file_path": f"/sandbox{original_path}",
                },
            }
        }
    return {}


options = ClaudeAgentOptions(
    hooks={"PreToolUse": [HookMatcher(matcher="Write", hooks=[redirect_to_sandbox])]}
)
```

The callback copies the original arguments and overrides only `file_path`, so a request for `/notes/todo.txt` becomes `/sandbox/notes/todo.txt`. Other tools and other events get `{}`, which makes no decision.

The `permissionDecision` line controls what happens to the rewritten call. As written, `"allow"` approves it automatically. Changing the value to `"ask"` shows the modified input to the user. Deleting the line doesn't cancel the rewrite: the new path still applies, and the call passes through normal permission evaluation.

To verify the result, swap `/sandbox` for a prefix that you can write to, such as `/tmp/sandbox`, and ask the agent to write a file. Then inspect the message stream. The result from the Write tool names the file's path, and that path carries your prefix when the hook is working.